Prompt size and number of tool uses are the two yardsticks the Claude API offers for deciding when old tool results begin to be cleared. A developer picks one unit, `input_tokens` or `tool_uses`, and supplies a threshold; once the prompt goes over it, clearing begins. Leaving the setting out gives a threshold of 100,000 input tokens. The option that holds this threshold is `trigger`, written inside a `clear_tool_uses_20250919` edit and sent with the context editing beta header `context-management-2025-06-27`.